To create an organization invite from Go, the Anthropic Go SDK posts to /v1/organizations/invites through the beta method `client.Beta.Organization.Invites.New`, which expects an `anthropic.BetaOrganizationInviteNewParams` value. Reading a single invite back means a GET request to /v1/organizations/invites/{invite_id}, and the beta method for that is `client.Beta.Organization.Invites.Get`. Whichever one is called, the caller receives `(*anthropic.BetaOrganizationInvite, error)`. In this example `client` is the SDK client, `ctx` is a `context.Context` and `inviteID` is a string.

```go
// body is an anthropic.BetaOrganizationInviteNewParams
created, err := client.Beta.Organization.Invites.New(ctx, body)

fetched, err := client.Beta.Organization.Invites.Get(ctx, inviteID)
```